Two situations explain why a Claude API route that gives each model its own prompt or tools can run with no prefix break. In one, the current model is unable to read the other model's thinking blocks, and unreadable blocks never reach the prefix check. In the other, the blocks are read, and the request passes because they carry no conversation record in their `signature`, as observed with Claude Opus 5.